Months ago, Tomás saved a preference for how hard Claude Code should work. After an update he found that Opus 5.5 ignored it. He also remembered that his `-p` scripts on Opus 4.8 used to disregard the level he set.

Both observations concern effort levels, which are chosen with `/effort` or the `effortLevel` setting. Claude Code 2.1.280 (September 22, 2026) changed two things. A level saved before `/effort` became per-model stopped applying to newly released models such as Opus 5.5, which start at their default until you pick a level. Tomás therefore needs to pick one for Opus 5.5.

The release also stopped Opus 4.7, Opus 4.8 and Fable 5 from holding their launch-default effort over other choices. Those choices were `/effort` in `-p` or the Agent SDK, a project, managed or `--settings` `effortLevel`, and a per-model level.